**I'm new to scripting Claude Code. How do I let it run tests and fix files without asking permission? Is everything I don't list blocked?**

List the tools with the `--allowedTools` flag, which lets Claude use them without a permission prompt. This non-interactive `claude -p` command runs a test suite and fixes failures with four tools listed:

```bash
claude -p "Run the test suite and fix any failures" \
  --allowedTools "Bash,Read,Edit,Write"
```

Leaving a tool off the list doesn't block it, since calls to unlisted tools still run if they don't need approval. Listed tools have limits too. Exceptions for the file tools include writes to protected paths and reads from network paths, and in auto mode and plan mode a classifier model can review `Bash` commands first.